**Q: Our users are spread across OpenCode, Docker Agent, Hermes Agent and OpenClaw. Can my MCP server pick one event delivery method that reaches all four?**

No single mode covers all four. The Events extension of the Model Context Protocol (MCP), `io.modelcontextprotocol/events`, delivers upstream events by poll, push or webhook, and the community-maintained MCP Extension Support Matrix splits these host applications into two groups:

- OpenCode and Docker Agent support Events by push only.
- Hermes Agent and OpenClaw support Events by webhook only.

Reaching all of them takes both push and webhook, and none of the four is listed for poll. Most Events implementations in the matrix predate SEP-3415 reaching Final and track the draft specification. A client uses the extension only if both it and the server declare it in the `extensions` field of their capabilities.